Luis dislikes arriving at a client meeting with several loose attachments. After reading his prep, he accepts one extra analysis and one added research topic, ignores the other offers, and wonders how many files he will end up with.

He will have one. The `/pre-meeting` skill in Claude for Financial Advisors, a plugin from Anthropic, has Claude run only the follow-ups the advisor accepts and fold each result into the file already written. A result lands in the Further reads block of the Portfolio Review, or in Talking Points where it belongs there, accepted research topics included. Claude is told never to produce a second document or add a trailing section. The offers Luis skipped leave no trace: when an advisor declines or doesn't answer, the document stands as written and nothing is marked pending.